A code-review bot makes several Claude API calls for each pull request and logs every response's `usage` object. Its maintainer has been multiplying total tokens by a single price and averaging per call, which misstates what a review costs.

Those logs can give a free baseline with two corrections from the `/claude-api cost-optimize` workflow. First, roll the `usage` objects up per task, not per request: all calls belonging to one pull request are summed together. Second, price four token counts separately, each at its own rate:

- regular input
- cache writes (1.25x input for the 5-minute duration, 2x for 1-hour)
- cache reads (a fraction of base input that differs by model)
- output

The rate and multiplier values come from the pricing page when it is fetched. Adding the four amounts gives the cost of one review without spending anything on new API calls.